**One thread across Word, Excel, PowerPoint and Outlook**

Working in one thread that crosses Word, Excel, PowerPoint and Outlook, with legal skills called up through `/` in a sidebar, is possible once Claude for Microsoft 365 is installed. The place to install it is Microsoft AppSource, at `https://marketplace.microsoft.com/en-us/product/office/wa200010453`. The sidebar offers the skills of whichever plugins from Anthropic's Claude for Legal repository are enabled, and it also gives access to connectors without leaving that surface.